Marisol runs the front office of a small landscaping company, and most of the business lives in online spreadsheets. She keeps copying rows into a chat window to get help with them, then pasting the answers back by hand. She wants an assistant that can open the file itself.

The Google Sheets plugin, listed in the Claude marketplace, is made for this. It connects Google Sheets to Claude so that Claude can read, analyze, and update a user's spreadsheets. That covers all three parts of Marisol's problem: seeing the data, making sense of it, and changing it.

To set it up, she opens the Google Sheets listing and chooses "Add to Claude." Claude works on spreadsheets that the user links to, so she then gives Claude a link to the sheet she wants help with.